**Q: We just added a human approval step to our agent and left the 5-minute prompt cache untouched. Should I expect spend to change?**

It can change a lot if approvals outlast the cache lifetime. Anthropic ran a 20-issue triage job with the plain 5-minute cache, meaning no requests were sent to refresh it during pauses. Mean cost per session in USD:

| Schedule | Claude Fable 5.1 | Claude Fable 5.2 |
| --- | --- | --- |
| No pauses | $2.42 | $2.18 |
| 10% of turns paused | $4.50 | $4.16 |
| Every turn paused 6 minutes | $22.89 | $20.36 |

Pausing one turn in ten nearly doubled the cost on both models, and pausing every turn multiplied it by more than nine.